A user's own records are the foundation for the evidence chain in one Claude marketplace plugin's review: its listing describes "the evidence chain rebuilt from your own records." The point is to learn what actually happened before anyone acts. The plugin making this claim on claude.com is "What If the Detective Built This," whose author is given as Lex.